Marisol directs a food bank with a small staff. She has a list of projects where she suspects AI could help, but nobody on her team has the time to take them on, and the budget has no room for a new hire. She wonders whether any program would put a trained person inside her organization.

Anthropic's Claude Corps does this. It places fellows who are early in their careers and trained in AI inside mission-driven nonprofit organizations. The fellowship is fully funded and lasts 12 months. A fellow works full-time and in person, embedded in the nonprofit and assigned to real projects. A nonprofit that takes on a fellow is called a host organization, and Marisol's food bank would have to apply to become one.